At a terminal, the default block of Anthropic's Terraform provider follows the active `ant` profile, so that profile should be a workspace login when the block manages Managed Agents resources on the Claude API. After an admin sign-in has made `admin` active, switch with `ant profile activate default`. Anyone who doesn't yet have a profile called `default` runs `ant auth login --profile default` instead, and the new login becomes the active one.